The path `/auth/claude` appears in Anthropic's HTML sample for the Claude sign-in button as an example `href`. It stands in for a route on the developer's own back end, the one that starts the sign-in. With the logo markup shortened, the sample reads:

```html
<a class="claude-button" href="/auth/claude">
  <svg ...>...</svg>
  Sign in with Claude
</a>
```

This button is part of Claude Platform OAuth, a beta service whose behavior can change.